**Reviewing our error handling for server tools on the Claude API. In which cases can a response arrive while the job is still unfinished?**

The server-side loop, in which Anthropic runs tools such as `web_search` or `code_execution`, hands control back early in two main cases, and each has its own fix.

If the loop hits its iteration limit while Claude is still iterating, you get `stop_reason: "pause_turn"`. Re-send the conversation, including the paused response, and the model continues.

If Claude calls a server tool and a client tool in the same group of parallel tool calls, you get `stop_reason: "tool_use"` along with a `server_tool_use` block that has no result block. Run the client tools and return their `tool_result` blocks; the API then runs the waiting server tool.